The Claude API supports OpenTelemetry tracing for two APIs: the Messages API and Managed Agents. Each has the status Available, and each covers all Claude models. OpenTelemetry is a vendor-neutral standard in which a trace records one request through a system and a span records one step, such as a model request or a tool use. An application on the Claude API can therefore trace its Messages API requests and its Managed Agents sessions alike.